Dana leads customer support and wants every agent to draft replies from the same reference material in Claude. She hesitates, because her own rough brainstorming conversations sit in the same workspace and she doesn't want to clutter anyone's view with them.

A public project fits. On Claude's Team and Enterprise plans, a classic project shared with the whole organization can be found by any other member who browses or searches the Organization tab in the Projects section, and they can use it to start a chat. Making the project public does not expose Dana's conversations. Her chats inside it remain private and inaccessible to other members unless she manually shares them. Public projects must be enabled for the organization, and admins can turn them off.